Dev's pipeline on a lab server, connected to Claude Science with remote control, needs more access than its confined environment permits. He can turn off the sandbox; these steps don't apply over SSH, and Team or Enterprise Owners can block them.

First he disconnects with Ctrl+C in the server's terminal or, for a background connection, runs:

```bash
~/.local/bin/claude remote-control --only-plugins claude-science --stop
```

Then he updates and reconnects:

```bash
~/.local/bin/claude update
~/.local/bin/claude remote-control --only-plugins claude-science --dangerously-skip-sandbox
```

He accepts the warning, signs in with the same Claude account, and answers the questions. In a new chat, he connects the machine from **Add compute**.

Code can now do anything he can there, including deleting files and sending out passwords and data, and in **Auto** mode Claude can run it without asking. Repeating the steps without `--dangerously-skip-sandbox` restores the sandbox, though code that already started may keep running.